**Where custom scan instructions go in the security audit prompt**

Custom security scan instructions in the Claude Code Security Reviewer GitHub Action are appended to the security audit prompt after the default "Data Exposure" category. Because they are added at that point, all of the default categories are still checked. The custom categories, which come from the file named in the `custom-security-scan-instructions` input, extend the default scan and do not replace it.